**Glossary: terms in the Amazon Bedrock setup for end-customer zero data retention**

Some companies that serve Claude through Amazon Bedrock can offer zero data retention (ZDR) to their eligible customers, called end customers, on certain models. The setup uses the following terms.

**Trusted access program.** This is the AWS mechanism through which an account gets ZDR for end customers. In the Amazon Bedrock console, the **Trusted access programs** page lists it on a card titled **Zero Data Retention for Platforms**.

**Program identifier.** The AWS CLI refers to the same program as `anthropic-zdr-platform`. Commands pass it with `--program-identifier` and run with `--region us-east-1`.

**Outbound identity federation.** This AWS account setting lets AWS confirm to Anthropic that the account belongs to you. Turning it on is the first command when you request access through the AWS CLI. That route calls for AWS CLI 2.42.0 or later and a role holding `sts:GetWebIdentityToken` and `sts:TagGetWebIdentityToken`. At least an hour must remain in the session, so the role has to permit sessions that last more than an hour.

**`eligible`.** An account must show this program status before it opts in. You read the status with:

```bash
aws bedrock get-trusted-access-program \
  --program-identifier anthropic-zdr-platform \
  --region us-east-1
```

**`enabled`.** This status marks an account that has opted in. You reach it by running `aws bedrock put-trusted-access-program-account-enrollment` with `--opt-in enabled`, and only once all traffic that isn't eligible for ZDR has moved out of the account.

**Retention mode `none`.** With this mode set, Amazon Bedrock blocks any model that would store requests or responses. Check the models you use before switching to it. An account or project that serves Claude Fable keeps its current mode, because `none` can block Claude Fable; contact the Anthropic account team instead.